A Python program streaming from the Claude API with the server-side fallback beta, which retries refusals on another model, may need to print text live, follow model changes and finish with the stop reason. Text arrives as a `text_delta` in `content_block_delta`, the model in `message_start` and in `fallback` blocks, and the stop reason in `message_delta`. Checking `event.type` on each event of the SDK's `stream` covers all of them.

```python
model = None
for event in stream:
    if event.type == "message_start":
        model = event.message.model
    elif event.type == "content_block_start":
        if event.content_block.type == "fallback":
            model = event.content_block.to.model
    elif event.type == "content_block_delta":
        if event.delta.type == "text_delta":
            print(event.delta.text, end="", flush=True)
    elif event.type == "message_delta":
        print(f"\n{model} {event.delta.stop_reason}")
```